**Preparing a live workspace before turning on EFS**

*Can I turn on Enterprise Frontier Safeguards in our live workspace today and sort out customer approvals next week?*

Do it in the opposite order. Once Enterprise Frontier Safeguards (EFS) is on, Anthropic can refuse requests that don't have an approved user profile ID, so turning it on first puts live requests at risk of refusal.

For an existing workspace that carries traffic, prepare three things beforehand:

1. Get the user profiles of the workspace's customers approved.
2. Send those user profile IDs with their requests.
3. Move any other traffic out of the workspace.

After that, turn on EFS in the Claude Console or with the Admin API.